**Q: So I've been reading up on webhooks for the Zoom plugin's scribe skill, and my understanding is that the webhook secret isn't strictly mandatory but I really ought to set one. Have I got that right?**

You have. The scribe skill's environment-variable reference, from the partner-built Zoom plugin in Anthropic's knowledge-work-plugins repository, marks `WEBHOOK_SECRET` as "Optional but recommended." It is the HMAC secret used to verify Zoom callback signatures. HMAC is a way of computing a signature from a message and a shared secret.

The secret is listed alongside `WEBHOOK_URL`, the public HTTPS callback for batch notifications. The two carry different labels: `WEBHOOK_URL` is simply optional, while `WEBHOOK_SECRET` is optional with an explicit recommendation to set it.